**Q: I tried a multi-region location when registering my Google Cloud bucket for Claude customer-owned storage. Is that allowed, and what does `unsupported_region` want from me?**

Multi-regions aren't accepted, and neither are dual-regions. In Enterprise Frontier Safeguards (beta), registering a bucket with the Admin API creates an External Storage, Anthropic's record of that bucket, and its `provider_config.region` must name one supported region. The **Connect storage** dialog in the Claude Console lists the regions you can choose from.

When registration fails with `unsupported_region` in `error.details.error_code`, send the request again with `us-east5` or another region from that list. Anthropic recommends `us-east5`, since it reads and writes your bucket from there, and a bucket elsewhere can affect your network transfer costs.